Letting the compiler flag a wrong guess is quicker than confirming every Anthropic C# SDK name in advance. A mistaken member name surfaces within seconds as an error such as `error CS1061: 'X' does not contain a definition for 'Y'`. So for a Claude API feature with an unfamiliar type, skip the reflection probe and the XML-doc inspection. Write the name that the SDK's namespace pattern suggests, such as `Tool*` in `Anthropic.Models.Messages` or `BetaTool*` in `Anthropic.Models.Beta.Messages`, then build and fix. The place to begin that loop is the minimal `Program.cs` skeleton: the `using` lines, an `AnthropicClient` and one awaited `Create` call.